`vault_ids` is a create-only field on sessions in the Claude Managed Agents beta. Vaults are the Managed Agents resource that holds credentials. The field can be supplied on CreateSession (`POST /v1/sessions`), and it is rejected on UpdateSession (`POST /v1/sessions/{session_id}`). This sets it apart from fields such as `metadata` and `title`, which UpdateSession does accept.